**We fire off lots of small calls to Claude Haiku 4.5 and keep hitting the request cap. Do other Claude models allow more requests per minute?**

Some do. Standard requests per minute (RPM) limits on the Claude API fall into two levels for Opus, Sonnet, and Haiku:

| Models | Start | Build | Scale |
| --- | --- | --- | --- |
| Opus 5.6/5.5, Sonnet 5.6/5.5, Haiku 5.5 | 4,000 | 10,000 | 13,000 |
| Opus 5, Opus 4.x, Sonnet 5, Sonnet 4.6, Haiku 4.5 | 1,000 | 5,000 | 10,000 |

Start, Build, and Scale are your organization's usage tier. On Start, switching from Claude Haiku 4.5 to Claude Haiku 5.5 takes you from 1,000 to 4,000 RPM. Move heavy traffic gradually, because each model has its own ramp limit on how fast usage can grow.